**We've got a command-line tool installed in our Managed Agent's sandbox, and it needs an API key to call its service. What do I actually have to register to make that work?**

Use a vault, the Claude Managed Agents store for environment variables and credentials. You register the API key together with two things: the environment variable name and the domains that the key can reach. After that, the CLIs installed in the agent's sandbox can use it to make authenticated API calls. The domain list matters because the real key is attached only to requests going to domains you allow. Environment variables in vaults were announced as a public beta on the Claude Platform.